To send a file to Zoom for a whiteboard import, an app uses the Upload file for whiteboard import API, which the classic OAuth scopes reference of the Zoom plugin for Claude (anthropics/knowledge-work-plugins) ties to `whiteboard_file:write` and `whiteboard_file:write:admin`. Moving a file in the other direction is a different permission. The Download Imported Whiteboard File API appears under the read scopes, `whiteboard_file:read` and `whiteboard_file:read:admin`.